**Where tool input and output from Claude Code end up**

File contents, command output, and pasted text do not vanish when they scroll off the screen in Claude Code. Anything that goes through a tool gets recorded in a session transcript saved to disk in plaintext form. These transcripts belong to the data that Claude Code generates during sessions, and they live alongside your hand-written configuration in the home directory folder `~/.claude`.